**My `response_format` schema has a custom `x-order` key and some `nullable` fields. Will Claude accept it through the OpenAI SDK?**

The `x-order` key depends on the model. In Claude's OpenAI SDK compatibility layer, a schema keyword that isn't part of JSON Schema triggers a 400 error, except on Claude 5.5 and earlier models. Remove `x-order` for any other model.

`nullable` is the exception to that rule, with limits on placement:

- **Accepted:** on strings, numbers, booleans, arrays and enums.
- **400 error:** on objects, alongside `anyOf`, `allOf` or `$ref`, and anywhere inside `allOf`.

Check where each `nullable` sits in your schema against those two lists before sending.